The FDA clinical protocol template in the clinical-trial-protocol skill of Anthropic's anthropics/healthcare repository singles out two kinds of adverse events (AEs) in Section 9.4.4, Safety Analyses. AEs leading to premature discontinuation from the study intervention and serious treatment-emergent AEs should be presented either in a table or in a listing. The information given should be consistent with Section 8.2, Safety and Other Assessments.